When can you finally discard history that was preserved for a running async tool call during beta threshold compaction in the Claude API? The call ending is not enough. Wait until the conversation compacts again, and confirm that the new summary exists and that no async call was in progress at that point. Everything ahead of this newer `compaction` block may then go. Discarding those messages also reverses the effect of each `tool_addition` or `tool_removal` block they contained.